Ravi builds an internal ordering service. He plans to let Claude call it from a Slack channel shared with a supplier, and to have the service check who asked so that only his colleagues can cancel orders.

That check can't rest on the identity token that Claude Tag presents over a federated connection, because the token doesn't name the person who asked. Wherever Claude can use a federated connection, it can use it for anyone it answers in that channel, including guests and the other company's people.

Ravi should grant that channel's agent only the access he'd give everyone in the channel, which here means leaving out cancellation. In public channels shared across workspaces, the reach is wider: sessions in other channels can use the same agent ID, so that agent's access must suit everyone in those channels too.